**Q: Dose justification in Anthropic's clinical-trial-protocol skill: what evidence for drugs, and what happens with devices?**

Subsection 4.3, Justification for Dose, covers both in this anthropics/healthcare skill. For a drug, Claude is told to explain how the dose was selected from the Phase 1 MTD (maximum tolerated dose) or RP2D (recommended Phase 2 dose), Phase 2 dose-finding and PK/PD (pharmacokinetic/pharmacodynamic) modeling. It adds rationale from preclinical data, such as animal studies and the HED (human equivalent dose) calculation, and from prior clinical data on safety and efficacy signals. Route and frequency are justified, and specific studies or data are cited.

For a device, the subsection gives device specifications and settings if applicable, procedure specifications such as surgical technique or implantation approach, and the rationale for procedure timing or frequency.